An operator who needs per-volume sizes on the host of a Docker Compose stack for self-hosted Claude Managed Agents gets them from `docker system df -v`. After spotting large volumes, the tempting next step is a blanket cleanup, and that step would erase the files of sessions that are still live and only sitting between turns. The command with that effect is `docker volume prune --all`. Never run it on this Docker host.